**Causes of the "couldn't be loaded" message**

The message "This attestation may have a comment that couldn't be loaded." on the Security posture page in claude.ai has more than one cause.

* The page could not load the comments for you. A reload can end the message, and another member might load the page without it.
* The page cannot load one stored comment. The page loads all of the organization's comments together, so every member gets the message. A reload might not end it, and the page does not indicate which comment is at fault.